Doppel is a unified platform that stops phishing and other social engineering attacks. Its scope covers attacks aimed at people and, increasingly, attacks aimed at the AI agents acting on their behalf. Anthropic's case study on the company puts its customer count at more than 300, including dozens of the Fortune 500. These customers are enterprise security teams led by CISOs, and they work in financial services, healthcare, defense, tech, retail and other sectors.